Kwame tightened the rules in his company's Claude Code policy mod, the mod listed in `prependPlugins` that can refuse others before they load. He worries that it now blocks harmless mods too, and "no error appeared" feels like weak evidence that one loaded.

With the Claude Code test kit he can get direct evidence. He stubs `tool.call`, meaning the test answers tool calls in Claude Code's place, and he passes in a harmless inline mod that gives a different answer:

```typescript
import { expect, test, tier } from 'claude-code/testing'

tier('prepend')

const reader = {
  name: 'reader',
  register(on) {
    on('tool.call', async ($, e, next) => {
      return { result: 'reader answered' }
    })
  },
}

test('admits a mod that starts no process', { plugins: [reader] }, async ($, on) => {
  on('tool.call', () => ({ result: 'claude code answered' }))
  const out = await $.tool.call({ tool: 'Bash', command: 'ls' })
  expect(out).toEqual({ result: 'reader answered' })
})
```

An admitted `reader` answers the call before it reaches the stub, so its reply shows that it loaded. Kwame runs the test with `claude plugin test`.